**Grid behind the data, open borders, four fixed colors**

To keep gridlines behind the plotted areas and bars, the example matplotlib code in Anthropic's initiating-coverage skill calls `ax.set_axisbelow(True)` after adding a dashed y-axis grid at `alpha=0.3`. It also removes the plot's top and right borders, called spines, and puts a frameless legend in the upper left corner. Series are colored #1f77b4, #ff7f0e, #2ca02c and #d62728, in that order. This styling belongs to charts 03 and 04, revenue by product and revenue by geography, in Task 4 of the skill (equity-research plugin, `anthropics/financial-services` repository).

```python
ax.grid(axis='y', alpha=0.3, linestyle='--')
ax.set_axisbelow(True)
```